# Worked example: a Docker Compose install joins a tunnel that already runs on Kubernetes

A team has a Claude Enterprise MCP tunnel installed in a cluster with the "Your own CA" option, in which they create the certificate authority (CA) and its key lives in the deployment. They now want another install of that tunnel on a Linux host with Docker Compose.

**Routes carry over.** Another install must use the same routes, so `docs` and `search` go under `routes` with their URLs in `config/mcp-proxy.yaml` and again by name in the client config:

```yaml
# config/tunnel-client.yaml
relay:
  tunnel_id: ${TUNNEL_ID}
  token_file: /etc/tunnel-client/connect-token
proxy:
  url: http://mcp-proxy:8080
  allow_non_loopback: true
drain_timeout: 60s
servers:
  - name: docs
  - name: search
```

The engineer leaves `${TUNNEL_ID}` unexpanded and runs `chmod 644 config/*.yaml`.

**The CA carries over too.** It is active on the tunnel and setup hasn't refused it, so the team takes its `ca.crt` and `ca.key` and neither creates nor adds a new one. This kind of CA lasts 5 years, and replacement is due more than 90 days before expiry.

In `docker-compose.yaml`, the `setup` service's `--register-ca` line gives way to this one:

```yaml
      - --ca-dir=/data/own-ca
```

Next the files are copied and setup runs:

```bash
sudo install -d -m 0700 -o 65532 -g 65532 data/own-ca &&
  sudo install -m 0400 -o 65532 -g 65532 /path/to/ca.crt /path/to/ca.key data/own-ca/ &&
  docker compose run --rm -T setup
```

**Cleanup.** Because the CA was reused, the engineer deletes the working copy of `ca.key`. For a newly created CA, the original key would move to a secrets manager instead. The copy in `data/own-ca` stays in both cases, since setup reads it.